A site engineer asked Claude to keep checking on a slow permit review, then left for a long stretch of field work. He later notices two things: one check came only on Monday morning after he had quit the app on Friday, and eventually Claude stopped arranging new checks.

Both follow from the rules for reminders in Claude Desktop on third-party (3P), available in Claude tab tasks from version 20.12914.0. A reminder is sent into the same task at a set time so that Claude continues working there. One that comes due while the app is closed is sent the next time the app opens, which explains Monday.

The halt comes from a limit: after 100 reminders in a row with no message from the user, Claude can't set another one in that task. The count covers consecutive reminders with no message from him.